Samir owns an online tea shop. He wants a helper that replies to shoppers' questions, notices when a message sounds disappointed, and picks up that someone keeps asking about caffeine-free blends. He is unsure which of Claude's abilities to build on.

The Claude Cookbook guide "Retrieval augmented generation" of July 2, 2024, whose run was recorded on older Claude 3 models, pointed to two capabilities as the key enablers for interactive systems and personalized user experiences. One is question answering. The other is text analysis, which includes sentiment analysis and understanding preferences.

For Samir, question answering handles the exchange with the shopper, sentiment analysis detects the disappointment, and preference understanding catches the interest in caffeine-free tea. Multimodal input and tool use are also Claude capabilities, but they were not the two highlighted for this purpose.